A solo developer building a legal-research agent on the Claude API wants one list of every way to keep a run from going on too long, sorted by what each one measures.

Limits can count tokens, calls or seconds. Each unit has a stop, enforced from outside the model, and a signal, a count the model can see and pace itself to.

| Counts | Stop | Signal |
|---|---|---|
| Tokens | `max_tokens`, enforced by the API | A task budget |
| Calls | A turn cap, enforced by your code | A last-call message |
| Seconds | A timeout, enforced by your code | A clock shown to the model |

Only the `max_tokens` stop comes from the API, so the developer writes the turn cap and timeout in the agent loop. The row to pick depends on the problem: seconds when a user is waiting, calls when loops are the risk, and tokens when replies run long.